The `invoked_by` column of the agent inventory in Anthropic's single-agent-loop-kit takes one of four values: `handoff` (the agent takes over the conversation), `tool_call` (it returns to the caller), `pipeline` (it has a fixed position in a sequence) or `entry` (the router or main agent). The `returns` column is `free_text` or `structured`. The `talks_to_user` column is `yes` only if the agent's words reach the user without another agent rewriting them. In the `prompt` column, size is given in rough tokens, for which characters divided by four is close enough.